Displaying another participant's shared screen in the Zoom Video SDK for Web requires a DOM element to render into, so the Zoom plugin's example waits 100 ms before rendering to ensure the element exists:

```javascript
await new Promise(resolve => setTimeout(resolve, 100));
```

After the delay, `stream.startShareView(element, payload.userId)` starts the view, and `stream.stopShareView()` ends it later. Which of the two runs depends on `payload.state`: 'Active' starts the view and 'Inactive' stops it. That payload is delivered by the `active-share-change` event.